**Q: Bash prints its own complaints like "command not found." Do I pass those along to Claude, and where do they go?**

Pass them along as the `content` of the bash tool's `tool_result`, with `is_error` set to `true`. Two typical cases in a Claude API integration are a command that doesn't exist, which yields "bash: nonexistentcommand: command not found", and a permission issue, which yields "bash: /root/sensitive-file: Permission denied". The second looks like this:

```json
{
  "type": "tool_result",
  "tool_use_id": "toolu_01A09q90qw90lq917835lq9",
  "content": "bash: /root/sensitive-file: Permission denied",
  "is_error": true
}
```

For the missing command, the block has the same shape and only the `content` string changes, along with the `tool_use_id` of that particular call. Either block goes back inside a `user` message, which tells Claude what occurred and that the call failed.